The `overrides` field in the `package.json` of the copilot-kit-ag-ui quickstart pins one `rxjs` version, so that the whole workspace shares a single copy of the library. The pin exists because the AG-UI client and the CopilotKit runtime exchange RxJS observables with each other. If two copies of `rxjs` are in the dependency tree, `instanceof` checks can break. The quickstart is Anthropic's finance assistant chat app in the anthropics/claude-quickstarts repository.